Whether reasoning survives a mid-conversation model switch between Claude Fable 5.2 and Claude Opus 5.6 depends on direction. Going from Fable 5.2 to Opus 5.6 preserves it. Going the other way loses it silently, because Claude Fable 5.2 can't read the thinking blocks that Claude Opus 5.6 wrote, and the API removes them without an error. During a migration, let any conversation that still needs its prior reasoning run to completion on `claude-opus-5-6`.